Three telemetry signals can show where developers struggle with Claude Code. A long unproductive session lasts over 30 minutes while `claude_code.commit.count == 0`. A tool rejection hotspot has more than 10 `claude_code.code_edit_tool.decision{decision="reject"}` events, grouped by developer and tool. An API error pattern emerges from counting `claude_code.api_error` grouped by error and model. Kashyap Coimbatore Murali's Claude Code ROI guide, published in Anthropic's claude-code-monitoring-guide repository, names these `longUnproductiveSessions`, `toolRejectionHotspots` and `apiErrorPatterns` in its pseudocode.